**`claude_desktop_workspace_folders_limited`**

`claude_desktop_workspace_folders_limited` (`ClaudeDesktopWorkspaceFoldersLimited`) is the Compliance API update for the choice an organization makes under the Claude Desktop setting "Allow workspace folders". The choice has two options. A value of true means "Allow only the folders on the list" is chosen, and false or null means "Allow all folders" is chosen. The value has an important limit: neither option applies while "Allow workspace folders" itself is off, whatever `current_value` or `previous_value` shows.